`multiagent` is the read-only attribute of the `anthropic_beta_agent` data source that holds a Claude Managed Agents agent's multiagent orchestration configuration. The data source is part of the Anthropic Terraform provider. For a single-threaded agent the attribute is null. Its schema has two nested attributes, one named `coordinator` and the other named `multiagent_20261001`.

```hcl
output "multiagent" {
  value = data.anthropic_beta_agent.example.multiagent
}
```